The Hostinger Connector plugin, listed in the Claude marketplace, reaches eight areas of Hostinger's services. They are Websites, Domains & DNS, Ecommerce, Email, Email Marketing, WordPress, Subscriptions & Payments, and VPS. Its listing describes it as a way to deploy, manage and monitor these services from Claude Code, so the scope runs from hosting and servers to mail, online stores and billing.